**Making something happen automatically at a Claude Code event**

Linting and logging are side effects that should fire on a trigger and usually don't need to affect what Claude sees. Claude Code covers this kind of background automation with hooks. You tie an action to a lifecycle event, such as a tool running or a prompt being submitted, and Claude Code runs the action when that point arrives. The action can be a script, an HTTP request, an MCP tool call, a prompt or a subagent. Context is used only when the hook's returned output is added as conversation messages.